Putting an established developer experience and a capable agentic core into one enterprise coding platform was the aim behind a project described in an Anthropic case study. The agentic core came from Claude, with Opus 4.1 providing inference. The user experience in VSCode and the JetBrains suite of IDEs, plus 100+ integrations, came from the company that chose to build the product, AI coding agent provider Zencoder.